**An agent I left running on Claude Managed Agents kept working much longer than I planned. Before I launch the next one, is there any kind of money ceiling I can attach to it?**

Yes, give it a session budget. In Claude Managed Agents, a session budget is a hard dollar cap on one session, so it is the control for keeping that session from spending past a fixed amount. Watch the unit when you set it, because the amount is written in cents: "2000" means $20, and "20" means twenty cents. Anthropic counts session budgets among the tradeoff levers, the ones that exchange cost for intelligence, rather than among the free savings. The details are at platform.claude.com/docs/en/managed-agents/budgets.